# Decision Guide: Choosing an XMemo Skill

XMemo is a memory plugin for Claude, listed in the Claude marketplace. Its skills, which are named procedures for specific tasks, each fit a different situation. This guide covers four of them, following the plugin's own descriptions.

**You have just installed or connected XMemo.** Use get-started. It is meant to bring a new user from install to a useful first result in under a minute. It also applies when someone is new to XMemo, asks what it can do, or asks how to start.

**You need to choose a direction.** Use brainstorm. This skill runs a structured brainstorm grounded in XMemo. It recalls prior goals, constraints, decisions, and failed approaches, then generates distinct options, tests them, and converges on a direction that the user approves.

**You want to know whether the work matches the plan.** Use audit-progress. It checks implementation or project progress against four things: the approved XMemo plan, the checkpoint (XMemo's saved working state for the project), the decisions, and current evidence. One case it is meant for is when Claude must verify another agent's completion report.

**An important conversation produced results worth keeping.** Use distill-session. It converts a Claude conversation or work session into concise XMemo outcomes that are ready for retrieval. Its uses include summarizing key points, preserving decisions along with their rationale, and extracting TODOs.